If the **Skip all approvals** mode (bypass permissions mode) is unavailable in Claude Desktop on 3P after an administrator enabled it, something else may be switching it off. For organizations that use the Enterprise Admin Console, being HIPAA-ready disables it. A device whose Claude Code managed settings hold `"disable"` for `permissions.disableBypassPermissionsMode` loses it too, and so does a deployment with `disableBypassPermissionsMode` set to `true`. Each of these, alone, wins over a `skipApprovalsEnabled` value of `true`.